An investment research app asks Claude for long company reports, and its developer has customized how long the server allows each request to run. Moving the quarterly run of several thousand reports into a cheaper background job produces a validation error.

The cause is `server_timeout_minutes`, the parameter for Server timeout, which is a beta feature. The background job uses the Message Batches API on Claude Platform, which processes many Messages API requests asynchronously. Most beta features can be batched, but this parameter is one of the few exceptions. Including `server_timeout_minutes` in a batch request returns a validation error, and a batch request uses the default server timeout.

The developer deletes `server_timeout_minutes` from each report request before placing it in the Message Batch and plans around the default.